Ngozi's document-analysis service has a helper agent that reads very long files. She would like that one helper to use a lower threshold for automatically compacting its conversation, and a teammate working in Python can't find any such setting.

The setting is `autoCompactWindow`, a numeric field of the Claude Agent SDK `AgentDefinition`. It lowers the auto-compact window for that agent when it runs as a subagent, and the value is a token count of `100000` or more. It requires TypeScript Agent SDK v0.3.296 or later. Her teammate can't find it because the Python SDK's `AgentDefinition` doesn't have this field. In TypeScript:

```typescript
const agents = {
  "long-reader": {
    description: "Reads long documents and extracts key points.",
    prompt: "You extract key points from long documents.",
    autoCompactWindow: 100000
  }
};
```